**What are the C# class names and settings for the Anthropic-managed flavor of Claude Models on Google Cloud? And is that client still in beta?**

It is in beta. For Claude Models on Google Cloud (Anthropic managed), the Anthropic C# SDK provides `AnthropicGoogleCloudClient` in the `Anthropic.GoogleCloud` package. You can supply the workspace ID in either of two places:

* `WorkspaceId`, set on a `GoogleCloudClientOptions` value. That options value is optional.
* The `ANTHROPIC_GOOGLE_CLOUD_WORKSPACE_ID` environment variable.

These names apply to the Anthropic-managed offering. Claude Models on Google Cloud (Google managed) is supported through another package, `Anthropic.Vertex`, so confirm which of the two you're on before installing.